**If we have a Claude for Government organization deactivated and change our minds, reactivating it puts everything back, right?**

Don't count on that. Deactivating an organization in Claude for Government, which Anthropic does at a tenant administrator's request, has two effects. Routing rules that target the organization stop matching, and the users still in it are deactivated too and can no longer sign in.

Reactivating the organization afterward does not necessarily reactivate those users. To keep someone's access intact, get them out of the organization beforehand; a routing rule on the Identity and access page can move people from one organization to another.